**Q: I want a log line every time the Claude API discards a thinking block in our Claude Fable 5.2 conversations. We have services in Java and C#. What do I read?**

A: Send the `thinking-binding-controls-2026-08-01` beta header, and the response lists each dropped thinking block in a top-level array called `input_transformations`. It reports both causes of a drop. One is a request that failed the prefix check (something before the block changed) while `thinking.block_binding.prefix_mismatch_behavior` was set to `"drop_block"`. The other is a model switch, where the new model can't read the block, as with Claude Fable 5.1 receiving Claude Fable 5.2's blocks. The spelling depends on the SDK language:

| Language | Field |
| --- | --- |
| Java, PHP | `inputTransformations` |
| C#, Go | `InputTransformations` |